An automated QA service drives a desktop point-of-sale app with mouse clicks and keystrokes, and all of its traffic goes through Amazon Bedrock. The developer heard that Claude Fable 5.2 rejects the older computer use tool and has blocked out a sprint to rewrite the agent loop.

On Amazon Bedrock, that rewrite isn't a condition of upgrading. Claude Fable 5.2 and Claude Mythos 5.2 both accept the earlier tool, `computer_20251124`, there. With the InvokeModel API, the request body must carry `computer-use-2025-11-24` in its `anthropic_beta` array:

```json
{
  "anthropic_beta": ["computer-use-2025-11-24"]
}
```

The exception covers Amazon Bedrock alone. On every other platform, a `tools` entry of type `computer_20251124` returns a 400 error on Claude Fable 5.2, and the `computer_toolset_20260801` toolset takes its place. If the service later moves off Bedrock, it will need that toolset and an updated agent loop.